PeakVI is a deep generative model for single-cell ATAC-seq (scATAC-seq) data, available in the scvi-tools library as `scvi.model.PEAKVI`. The PeakVI reference in the scvi-tools skill of Anthropic's Bio-Research plugin lists four things that it does. It models binary accessibility, meaning that each peak is treated as open or closed. It handles batch effects. It provides a latent representation that can be used for clustering. It also enables differential accessibility analysis, which compares peak accessibility between groups of cells.